The value `"user_actor"` shows up in the Claude API reference's sample organization invite next to a user ID, `user_01WxYzAbCdEfGhJkMnPqRsTu`, which begins with `user_`. The first is stored under `type` and the second under `user_id`. Both belong to the object named `created_by` in the example response of the beta Get Invite endpoint, `GET /v1/organizations/invites/{invite_id}`.